**Q: We've stopped using one of our federation issuers in the Claude API and I'd like to retire it. I looked for a delete call and couldn't find one. What am I supposed to send?**

The operation to look for is Archive Federation Issuer. It is a **POST** request to the issuer's path with `/archive` added at the end:

```
POST /v1/organizations/federation_issuers/{federation_issuer_id}/archive
```

Put the issuer's ID in place of `{federation_issuer_id}`. The five issuer endpoints in the beta organization reference are create, list, get, update and archive, and none of them uses the DELETE method.

Archiving requires an OAuth access token with the `org:admin` scope. That token comes from `ant auth login --scope org:admin` or a workload identity federation rule, and Admin API keys are not accepted.